To make webinar-based drafts in Claude Cowork match the voice and structure of what a brand already has live, Claude needs to read the published blog, which the HubSpot connector allows. Avoiding angles that are already on the content calendar calls for the optional Notion connector. Sending long-form drafts to Docs for review, or fetching brand assets, calls for the optional Google Drive connector. Each tool Claude should use gets its own connector, and permissions and access stay under the user's control.